**Q: The camera is blocked in my embedded Zoom page. I'm guessing that points to the iframe's allow attribute, not my server headers?**

Good guess. The troubleshooting table in the Web SDK Embedding guide of the Zoom plugin for Claude, a partner-built plugin in Anthropic's knowledge-work-plugins repository, pairs a blocked camera or microphone with checking the iframe's `allow` attribute. The guide's minimal iframe uses `allow="camera; microphone; display-capture"`. Headers come up for the other two problems in the table:

| Issue | Solution |
|---|---|
| Camera or mic blocked | Check the `allow` attribute |
| SharedArrayBuffer error | Add the COOP/COEP headers |
| Cross-origin errors | Configure CORS properly |

COOP/COEP refers to the response headers `Cross-Origin-Opener-Policy: same-origin` and `Cross-Origin-Embedder-Policy: require-corp`.